# Worked Example: Planning for Refusals in the Beta Messages API

A developer calling the beta Messages API (`POST /v1/messages`) wants a fast request that can move to another model if the requested model declines for policy reasons. The `fallbacks` parameter is an opt-in server-side retry on substitute models, tried in order. Some models do not support it and return a 400 error for a list of fallback models.

**The main request.** It sets `speed` to `"fast"` for high output-tokens-per-second inference, where the other value is `"standard"`. Some models need the `fast-mode-2026-02-01` beta header for `"fast"`. For `thinking`, the four types are `enabled`, `disabled`, `between_tools` and `adaptive`. The model determines which ones are accepted and what an omitted `thinking` does, so the developer checks before choosing `adaptive`.

**The fallback entry.** An entry can carry its own `thinking`, which takes those same four types or `null`. Its rules apply with the `server-side-fallback-2026-07-01` beta header.

```json
{
  "max_tokens": 6000,
  "speed": "fast",
  "thinking": {"type": "adaptive"},
  "fallbacks": [
    {
      "model": "<fallback model>",
      "thinking": {"type": "enabled", "budget_tokens": 2048}
    }
  ]
}
```

Had the entry left `thinking` out, the attempt would use the request's setting when the fallback model supports that `type`.

**A related mechanism.** The `resumption` parameter also touches refusals. When it is enabled, `stop_details.resumption` says whether a token continues the turn. The continuing request sends that token:

```json
{"resumption": {"type": "enabled", "token": "<token>"}}
```

The token comes from the response being continued, and after a refusal it is for another model.